**Briefing for a product manager: what remote MCP servers would change in our Claude-based product**

You asked for a non-technical summary before the planning meeting. Our product is built on the Claude API, and engineering has suggested connecting it to remote MCP servers.

**What they are.** Several companies run their own servers that give remote access to various services and tools over a protocol called MCP. Developers reach those servers through the Anthropic MCP connector API.

**What we gain.** The gain is a wider set of capabilities, and it reaches two groups. Our developers get more services and tools to build with, and our end users get a product that can do more through them.

**What stays the same.** Once a remote server is connected, its tools are triggered with the same behavior as any other tool Claude has. Engineering does not need to plan for special triggering rules just because a tool comes from a remote MCP server.

**What we must not claim.** Anthropic lists example remote MCP servers in its Claude Platform documentation, but those examples are third-party services designed to work with the Claude API. They are not owned, operated or endorsed by Anthropic. A launch announcement that called one of them "Anthropic's server" or "endorsed by Anthropic" would be wrong.

**What we have to decide.** Connections should be made only to servers we trust. For the meeting, please bring the list of outside services customers ask about most, so that engineering can check which have a remote MCP server and assess each provider.